**`manual` marketplaces and plugin deletion**

A `manual` marketplace is the condition for `DELETE /v1/organizations/plugins/{plugin_id}` in the Claude Enterprise Plugins API. Every plugin in such a marketplace can be deleted, a member's plugin included, even when that member has left the organization. For an organization-owned plugin, the installation settings go too. For a member-owned one, its shares are withdrawn and its owner loses it as well. Plugins in a marketplace synchronized from Git get a `400`. Take those out of the repository, or remove the marketplace in claude.ai.